A fashion label's internal form lets staff pick a budget code and a team name for each claude.ai project, then writes them to Claude Enterprise. The developer has to decide, per field, between a fixed list and a text box.

Project tags (beta) expose the answer in each tag key's `allow_any_value` field, returned when the Admin API lists tag keys. A tag key is a reporting category such as `cost_code` or `team`. With `allow_any_value: false`, labeled **Predefined values only** in claude.ai, a project can take only values on that key's own list, so the form offers a fixed list and a new code like `CC-4410` is added to the key's list first. With `allow_any_value: true`, labeled **Any value**, a text box works, because any valid value is allowed. Archived values are the exception and aren't allowed even under **Any value**.